**`OfWaitTool20261101` (Go) and `ofWaitTool20261101` (Java)**

`OfWaitTool20261101` in the Claude Go SDK and `ToolUnion.ofWaitTool20261101` in the Java SDK are the tool union variants that carry the wait tool. Async tools on the Messages API require this tool in `tools`, so that Claude has something to call when it can only wait for a slow call's result. Go supplies a pointer to a `WaitTool20261101Param` and wraps the seconds in `anthropic.Int`. Java supplies a built `WaitTool20261101` and gives the seconds as a long, `600L`.

```go
{OfWaitTool20261101: &anthropic.WaitTool20261101Param{MaxWaitSeconds: anthropic.Int(600)}}
```

```java
ToolUnion.ofWaitTool20261101(WaitTool20261101.builder().maxWaitSeconds(600L).build())
```